`cowork_act_without_asking_mode_enabled` and `cowork_auto_mode_enabled` describe two different approval modes in the response of the Compliance API's `GET /v1/compliance/organizations/{organization_id}/settings`. The first, admin setting "Allow 'Skip all approvals' mode", reports whether members can let Claude act in Cowork without asking for approval. In unified Chat and Cowork, it applies to scheduled tasks and the built-in browser. The second, admin setting "Allow Auto mode", reports whether members can let Claude approve its own actions after a safety check, and it applies to Cowork and to unified Chat and Cowork.